**Q: If I ask Claude for a step-by-step guide with the customer-support plugin's /kb-article command, what sections will the draft have?**

The `/kb-article` skill in Anthropic's customer-support plugin uses its how-to template for step-by-step instructions for accomplishing a task. The title takes the form "How to [accomplish task]" and an overview follows. After that come Prerequisites, numbered Steps, Verify It Worked, Common Issues and Related Articles. The template looks like this:

```
# How to [accomplish task]

[Overview — what this guide covers and when you'd use it]

## Prerequisites
- [What's needed before starting]

## Steps
### 1. [Action]
[Instruction with specific details]

### 2. [Action]
[Instruction]

## Verify It Worked
[How to confirm success]

## Common Issues
- [Issue]: [Fix]

## Related Articles
- [Links]
```